Claude Code is an agentic coding tool from Anthropic, and its home is the developer's terminal. Two points define it in this description: it is agentic, and it is a coding tool that lives at the command line. Developers use it there to build software with Claude, covering planning, writing, debugging and shipping.